**Three ways to distribute a Claude connector**

A connector is how people who use Claude see an MCP server, and they add one in one of three ways. As a custom connector, it is added by URL, with no Anthropic review. From the directory, it is found in Claude after Anthropic approves it. Inside a plugin, it is installed together with the skills that teach Claude to use it. The server's developer decides how people get it.